**Decision guide: which credential should a plugin marketplace use in Claude Desktop on 3P?**

Each entry in the managed-configuration key `allowedPluginMarketplaces` has a `credentialKind` that determines what is sent with a fetch. Start from the entry's required `source`: `github` for a GitHub repository (with `repo`), `git` for an HTTPS Git remote (with `url`), or `url` for a hosted `marketplace.json` (with its direct HTTPS address in `url`). The in-app configuration window shows these as GitHub, Git URL and Marketplace URL.

**Does the marketplace need no sign-in?** Choose `anonymous`, or leave the field unset so that nothing is sent.

**Do users already have Git access to it?** Choose `userGit`, which sends the user's Git credential.

**Is the manifest hosted on your gateway or bootstrap server?** Choose `inferenceCredential`, which sends the gateway or bootstrap credential. Only `url` sources accept it, and the manifest must be on that server's origin.

**Do you issue tokens with your own tooling?** Choose `credentialHelper`, and name an executable that prints the access token in the entry's `credentialHelper` field. The token travels as the Git password for user `x-access-token`, which GitHub, GitLab and Azure DevOps accept. For `url` sources it is sent as `Authorization: Bearer`.

The helper option raises a consent question. When a bootstrap server delivers the `credentialHelper` value, it applies only after the user approves it, unless machine-scoped device management set that server's address. The `trustBootstrapDelivery` key overrides that default. No approval is needed for a value set in an MDM profile, the local configuration file or the Enterprise Admin Console.